The `use_cache` parameter of the Claude API's web fetch tool decides whether cached content may come back. It defaults to `true`. The tool caches results for better performance and fewer redundant requests, which means a result may lag behind what is live at the URL. Cache behavior is managed automatically and may change over time. A value of `false` fetches fresh content at the cost of higher latency, and the parameter needs `web_fetch_20260309` or later.

```json
{
  "tools": [
    {
      "type": "web_fetch_20260309",
      "name": "web_fetch",
      "use_cache": false
    }
  ]
}
```